# Test plan for a hand-written Claude API tool loop

These tests exercise the code that builds the follow-up request after a Claude API response arrives with `stop_reason` set to `tool_use`. In that response, each `tool_use` block asks the application to run a client tool, and the application answers with `tool_result` blocks.

1. **History is preserved.** Assert that the new request holds every earlier message, then the response's `content` as an unmodified `assistant` message, then the `user` message of results.
2. **Tools are resent.** Compare the `tools` of the follow-up with those of the first request. They must be the same.
3. **The loop continues.** Feed two consecutive responses that both stop with `tool_use`, and expect two full rounds of running tools and returning results.
4. **Counts match under failure.** Supply four `tool_use` blocks and make one tool throw. Expect four `tool_result` blocks, since a failed tool still needs an answer.
5. **Text trails the results.** With only client tools in the assistant turn, add a comment and assert that it sits after the last `tool_result`. Text ahead of a result causes a 400 error.
6. **Pending server tools suppress text.** A server tool runs without application code and appears as a `server_tool_use` block. Include one that has no result block yet, and assert that the reply contains `tool_result` blocks exclusively. Trailing text would end the turn early, and when Claude called that server tool directly, the request fails with a 400 error naming the unresolved tool.
7. **Toolset members echo their toolset.** For a computer use or browser use member, assert that the result repeats the call's `toolset_name`, because the API rejects a member result that omits it.
8. **Member content stays narrow.** Permit only `text` and `image` blocks, plus at most one `browser_state` block for browser use. Tab-management members return that block and nothing else.